Homeowners using a renovation tracker each have one months-long chat per project. When those chats began failing, the developer upgraded the agent to a supported Claude model and added retry logic. Fresh projects work, while the old chats still fail on every message.

Retrying can't help. In Claude Managed Agents (beta), each chat is a session, and an existing session can't change its model. A model change on the agent takes effect for sessions created afterward. Once the model behind an older session is retired, each new turn produces a `session.error` event of type `model_request_failed_error`.

The projects have to continue in new sessions created with the updated agent, which in Python means calling `client.beta.sessions.create()`. If that code pins an agent version, it must pin the new one. Doing this before the date on the Model deprecations page avoids the failed turns.